**Linking a headless session to a distributed trace**

Tying a Claude Code session into a distributed trace was supported for SDK and headless use from April 15, 2026, when version 2.1.110 shipped. The trace context was passed in through the environment of the session. The two variables that these sessions picked up for trace linking were named `TRACEPARENT` and `TRACESTATE`.